A platform administrator at a hospitality company, Elias, keeps an inventory of everything his team's Claude integration depends on. He is adding rows for the add-ons that generate spreadsheets and slides, and is unsure which columns describe them.

The add-ons are Claude Skills, a beta Claude API feature that packages instructions, code and resources. According to the Claude Cookbook Skills tutorial of October 14, 2025, five pieces of metadata describe each Skill:

- `skill_id`: a unique identifier, for example "xlsx" or "pptx"
- `version`: a version number or "latest"
- `name`: a human-readable name
- `description`: what the Skill does
- `directory`: the Skill's folder structure

Two of them appear when a Python request to `client.beta.messages.create()` selects a Skill:

```python
container={"skills": [{"type": "anthropic", "skill_id": "pptx", "version": "latest"}]}
```

Elias can use the five fields as his columns.